**The `signature` field of a thinking block (Claude API)**

The `signature` on a `thinking` block is a cryptographic signature over Claude's full, unsummarized reasoning. The Claude API verifies it when the block is sent back, so thinking blocks must return byte-for-byte, signature included. A Claude Cookbook test on Claude Sonnet 5.5 replaced only the last four characters, using the Python SDK:

```python
tampered_turn = []
for block in response.content:
    block_dict = block.model_dump()
    if block_dict["type"] == "thinking":
        block_dict["signature"] = block_dict["signature"][:-4] + "AAAA"
    tampered_turn.append(block_dict)
```

Sending `tampered_turn` as the assistant turn produced a 400 `invalid_request_error`: "messages.1.content.0: Invalid `signature` in `thinking` block".